**We're on Google Cloud with a private SPIRE setup. What pieces would an automated key sync to Anthropic need?**

Two pieces, and neither requires a public discovery endpoint. The first is a BundlePublisher plugin on SPIRE Server, configured with `format = "jwks"`, which pushes the JWT signing keys to external storage on every rotation. The plugin options are `aws_s3`, `gcp_cloudstorage` and `k8s_configmap`, so `gcp_cloudstorage` is the one to look at on Google Cloud.

The second piece is yours: update the federation issuer's inline keys through Anthropic's Admin API. The plugin alone only places the JSON Web Key Set (JWKS) in storage. In that update, add new keys before workloads present them and remove superseded ones after their tokens expire, because stale inline keys stay trusted indefinitely.